Workflow automation, in Anthropic's "The founder's playbook: Building an AI-native startup," is an "on-demand, automated ops team." It offloads work that falls mainly on the founder in a lean startup: scheduling, updating the CRM, pulling weekly reports, keeping documentation current, publishing content and tracking compliance requirements. Recurring operational tasks can be configured to happen automatically. The playbook's examples are a CRM that updates when a deal moves, a weekly report that compiles itself, and product documentation that gets updated in sync with product changes.